Two agents that do similar work can end a month with very different Claude API bills. The gap usually comes from the two main drivers of monthly cost: which model each agent calls and how often each one runs. An agent triggered every few minutes makes far more calls than one triggered once a day. Developers who want to watch that spend can open the Cost page in the Claude Console, located at `platform.claude.com/spending/cost`.